**One week on Claude Platform: a chronology of December 11 to 17, 2026**

This chronology follows five releases that concerned what an organization may do and who may do it.

On December 11, the Compliance API gained the ability to delete projects in the new projects experience, and their files. The deletion reaches further than the project: its remote sessions are deleted too, which can affect chats that continue in them. Anything that must be kept has to be exported first.

December 14 marked the end of the beta for the Plugins API. Its users are Claude Enterprise organizations, which could inventory their plugins, publish new versions from their own pipelines, and control who can use each plugin.

A tightening followed on December 15. The Claude API started to reject more of the calls made from Claude Managed Agents cloud sandboxes that have `limited` network access. One example was a call made with another organization's API key or token. The errors reached sandboxes in stages, so a call that still succeeded in one sandbox could already fail in another.

December 16 brought a beta launch aimed at builders of connectors, apps, and websites: support for signing in with Claude. Their users could sign up or sign in with a Claude account.

The week closed on December 17 with Enterprise Frontier Safeguards (EFS). Companies could now offer EFS to their own customers, under two conditions: the company had to be approved, and the customers had to be eligible. Offering EFS was in beta.